**Q: Collaborators lookup came back `No project is found with the provided id.` Safe to close the ticket as "project deleted"?**

Not on that evidence alone. In the Claude Compliance API, the project detail, attachments, and collaborators endpoints all return this 404 (`not_found_error`) when the project ID does not exist or the project was deleted. There is also a third reading: the API doesn't return every project in the new projects experience, so a project that still exists can produce the same error.

Before closing, look through recent `claude_project_created` and `claude_project_deleted` activities in the Activity Feed for that project. Bear in mind that a deletion by your organization's retention policy records no `claude_project_deleted` activity.